**Three entry routes to the Claude API**

Access to the Claude API is not free by default. Anthropic offers no free tier for it, there is no trial that a developer can activate alone, and a newly created account comes without complimentary credits. Getting started means taking one of three routes, and each suits a different kind of user.

The first route is a direct purchase. A developer buys credits in the Claude Console, on the Billing page at `platform.claude.com/spending/billing`. The smallest amount accepted is $5 USD. A student building a weekend prototype with no subscription to draw on would take this route.

The second route runs through a subscription. Three Claude plans come with API credits each month: Max, Ultra, and Team. A subscriber to one of them claims the included credits and uses those to begin working with the API. A freelancer who already pays for Claude Max, for example, can claim the monthly credits instead of making a purchase first. These credits come from the plan, not from the act of opening an API account.

The third route is for organizations that are assessing the Claude API for enterprise use. Such an organization can ask Anthropic's sales team about a trial at https://claude.com/contact-sales. Because no self-serve trial exists, the request goes to sales and not through a sign-up option.

| Situation | Route |
| --- | --- |
| Wants to pay and start building | Buy at least $5 USD of credits on the Billing page |
| Holds a Claude Max, Ultra, or Team plan | Claim the plan's monthly API credits |
| Evaluating for enterprise use | Contact sales about a trial |